Most clients of a factory quality-report tool qualified by appearing in Anthropic's published file of companies. One qualified under criteria that Anthropic approved in writing. The developer needs to record both outcomes without wiping what each customer record already holds.

Marking an end customer as eligible for zero data retention (ZDR) is a user profile update, `POST /v1/user_profiles/{id}`, sent with the `platform-efs-attestation-2026-11-05` beta. It sets the `efs_edc_20261119` key in `policy_attestations`.

For a client matched against the eligibility list, the value names the list version used for the match:

```json
{"type": "list", "eligibility_list_id": "elst_011CZkZEw1jJdr7oATSiWoB2"}
```

For the client who meets the criteria approved in writing, the value is:

```json
{"type": "policy"}
```

Other keys in `policy_attestations` stay as they are. An organization that has to name a list version gets a `400` if it sends the `policy` value.